**I figured going from Claude Fable 5.1 to Claude Opus 5.5 would carry the reasoning over, since 5.5 is the bigger number. Why am I seeing `model_binding_mismatch`?**

Version numbers don't decide it; each model reads a fixed set of other models' `thinking` blocks. Claude Opus 5.5 reads blocks from Claude Opus 5, from earlier Opus, Sonnet and Haiku models, and from Claude Sonnet 5.5 and Claude Haiku 5.5. It reads none from any Claude Fable or Claude Mythos model. For preserved thinking, your move therefore counts as a downgrade: the Claude API drops the Claude Fable 5.1 blocks for that request as `model_binding_mismatch`. The call still returns 200, whether `prefix_mismatch_behavior`, the setting for edited history, is `"error"` or `"drop_block"`.